Hoping to capture everything, an analyst set the start date of her export to years before her company adopted Claude. Several old pages that she knows exist still failed to appear.

Her request to `GET /v1/compliance/apps/code/artifacts` in the Claude Compliance API used an `updated_at` filter. The endpoint offers four operators, all in RFC 3339 format: `gt` (after), `gte` (at or after), `lt` (before) and `lte` (at or before). When several are combined, they are AND-ed to the tightest bound.

A wide range does not make the result complete. The time filters match an eventually-consistent index, one whose updates can lag behind publishing. Artifacts published before `updated_at` was recorded have a null value there and never match any time filter. For compliance-complete enumeration, or any listing that must be exhaustive, she omits the time filter entirely.